**How to go from a prompt to an exported design with CoDesign**

CoDesign is a plugin in the Claude marketplace that gives AI agents a design engine. Three parts of its listing bear on making something new: the create skill, the formats skill and the export options.

1. **Ask for a new design.** The create skill is used when a user asks to create, generate or make a new design from a prompt. Static requests it covers include a deck or slides, a poster, a flyer, a social post and a business card. It also covers video, such as an animated post, a reel, or a clip with music or voiceover.

2. **Identify the canvas format.** The formats skill is the plugin's canvas-format reference for CoDesign designs, organized as one file for each screen or print format. The names include ig-post, ig-square, ig-story, tiktok, yt-shorts, widescreen, linkedin-post, x-post, youtube-thumbnail, deck and poster. A poster request has the poster file to consult, and a slide request has the deck file.

3. **Pick the export.** According to the listing, CoDesign exports print PDFs and videos. The print PDFs come with CMYK, the four-ink color model of printing, and bleed, the artwork that runs past the trim edge. A business card or flyer bound for a printer suits the print PDF, and a reel suits the video export.

4. **Fix details by hand if needed.** The listing states that every design opens in a built-in editor, where manual fixes can be made.